Boat owners at a marina often ask about berth fees early in a chat and come back to them much later. The developer plans a home-made list of "functions already found" so that the assistant, running on `claude-sonnet-5-5`, can skip a second lookup.

The tool search tool on the Claude API makes that list unnecessary. Its results contain `tool_reference` blocks, pointers to discovered tools, and the API expands them into full definitions wherever they sit in the conversation history. A fee calculator discovered in turn two is therefore still callable in turn nine without another search.

This depends on the history being intact. On every next request, pass the assistant's content back unchanged, including the `server_tool_use` block (the search call) and the `tool_search_tool_result` block (the search results). The `tools` array stays the same as well.